Where is the page for trying the account prompt? A developer of a bike-repair booking tool has deployed her changes and can't find it from the public listing. She also wants a second run under a spare Claude account.

The entry point is in the Claude Console. For sign-up from your connector, the Signing in with Claude beta feature that offers **Continue with Claude** to people adding a connector, each connector has a test page on claude.ai. She opens the OAuth app's **Settings** tab and finds the connector under **Connectors**. Its row gives two routes. **Test sign-in** opens the page as the account that she uses in the Console. **Copy test link**, in the row's menu, gives a link that she opens as another account, which covers the spare one.